The iterative coding loop is the example use case of the Claude Cookbook evaluator-optimizer recipe (Python, December 2024). Its task is a stack with O(1) `push(x)`, `pop()` and `getMin()`. In the published run, the first attempt was algorithmically correct, yet the evaluator rated it NEEDS_IMPROVEMENT over error handling, type hints, docstrings and input validation. The second generation added exceptions, type hints, docstrings and a type check.

```python
task = """
<user input>
Implement a Stack with:
1. push(x)
2. pop()
3. getMin()
All operations should be O(1).
</user input>
"""

loop(task, evaluator_prompt, generator_prompt)
```